Code that runs unattended in every round of a Claude app eval, under approval the user gave earlier, should live where it cannot be written silently. A write can land in the project's working directory without notice, while a write to the claude-api skill's directory outside the project still triggers a permission prompt. For this reason the report builder executes from the extracted skill directory alone, and a `build-report.mjs` that turns up anywhere else, including one copied into the project, is not run.